**Q: Claude just called an API that doesn't exist, with total confidence. Did it look the thing up and grab the wrong entry?**

No lookup failed, according to Lydia Hallie's July 7, 2026 article on Claude Code. The article describes this case, a hallucination, as the model's weights producing a token sequence that looks plausible from training patterns. Weights are the billions of numbers fixed during training that turn your input into probabilities for the next token. An invented API call comes out of that same prediction process: the sequence resembles patterns from training even though the API it names isn't real.